**Comparing a tracker with the conversation, on a schedule**

A tracker and a channel's discussion can disagree: the thread says a task slipped, yet the tracker lists it as on time. Claude can check one against the other at scheduled times and post just the items someone should look at. This works because scheduled work in Claude Tag uses whatever tools are connected to the channel it runs in. The feature doing the comparison is a routine, Claude Tag's name for a recurring scheduled task.